"There may be a race in the sync code" is all a reviewing agent returns for a shared grocery-list app. The lead agent cannot verify that, and an empty report leaves it unsure whether anything was examined.

In Claude Managed Agents (beta), the reviewer's own `system` prompt can pin down both scope and report format. Passed to `client.beta.agents.create(...)` in the Python SDK:

```python
system="Review only the files you are pointed at. Look for concurrency bugs: unsynchronized shared state, lock ordering, non-atomic read-modify-write, retries without idempotency. Report each finding as file:line, the interleaving that triggers it, and a suggested fix; say plainly if you found none."
```

The prompt asks for three things per finding: a file:line location, the interleaving (the order of concurrent operations) that triggers the bug, and a proposed fix. It also asks for an explicit statement when nothing turned up. Findings in this form are ones the lead can merge across reviewers and check against the code.